Gideon, who owns his school district's Claude Enterprise organization, tightened outbound network rules and expected that to stop Claude from looking things up online or working through staff browsers. Teachers report that both still happen.

He adjusted a control that doesn't reach those features. Network egress permissions, which Claude Cowork otherwise respects, don't apply to the web search tool or to MCPs (Model Context Protocol connections), including Claude in Chrome. Each feature has its own switch for Team and Enterprise owners:

- Web search: turn it off in **Organization settings > Capabilities**. This covers Cowork and Chat.
- Claude in Chrome: turn it off in **Organization settings > Claude in Chrome**.

Because the two controls sit on different settings pages, Gideon visits both. He should also tell teachers that web search goes away in Chat as well as in Cowork.